**Same binary, three places: where MCP tunnels `setup` runs and where it writes**

Anyone looking for a tunnel's generated credentials first has to know how the setup component was started. For MCP tunnels on Claude Platform, in research preview, that component is the `setup` binary inside the `mcp-proxy` image, with `init` and `renew-cert` as its documented subcommands. Both take `--output`, whose value is either `dir:/path` (a directory) or `k8s-secret:NAME` (a Kubernetes secret).

**Under Docker Compose.** The operator starts it with `docker compose run --rm setup <subcommand>`. The automatic destination applies only inside a Kubernetes pod, so `--output` is mandatory here. Look wherever that flag pointed, for example:

```bash
docker compose run --rm setup renew-cert --output dir:/data
```

**Under Helm.** The operator depends on the chart's hooks and CronJobs rather than typing the command. The chart passes `k8s-secret:<release>`, so the secret carries the release name. For a release called `docs-tunnel`, the value is `k8s-secret:docs-tunnel`.

**In a Kubernetes pod with no `--output`.** The binary detects the pod and uses `k8s-secret:mcp-tunnel`.

The second and third cases are easy to confuse. Suppose the `docs-tunnel` release was provisioned by the chart, and someone later runs `setup renew-cert` by hand in a pod without the flag. That run targets the secret `mcp-tunnel`, while the chart's outputs went to `docs-tunnel`. Passing `--output k8s-secret:docs-tunnel` points the manual run at the destination the chart used.